**One summary from three related subleases**

Three related sublease agreements can be summarized together by treating them as one long text. Python's `+` operator joins them before any chunking takes place:

```python
text = document1 + document2 + document3
long_summary = summarize_long_document(text)
```

The combined string is then chunked, each chunk gets its own summary from Claude, and those summaries are merged. This concatenate-first approach is how the Claude Cookbook's "Summarization with Claude" guide, dated August 7, 2024, applies meta-summarization to multiple documents through its `summarize_long_document` function.